**Encrypt/decrypt on the whole project should be enough for Anthropic to use my Cloud KMS key, shouldn't it?**

That plan needs two corrections. First, Claude's customer-managed encryption keys (CMEK) setup gives Anthropic's service account two roles:

- Cloud KMS CryptoKey Encrypter/Decrypter (`roles/cloudkms.cryptoKeyEncrypterDecrypter`)
- Cloud KMS Viewer (`roles/cloudkms.viewer`)

Second, the grant is scoped to the key itself, not the key ring or project. In the Google Cloud console, select the checkbox next to the key on the key ring details page, open **Permissions**, and click **Grant access**. Confirm that **Resource** shows the key. Enter `anthropic-cmek-client-us@gcp-anthropic-cmek-clients.iam.gserviceaccount.com` under **New principals**, choose the first role, use **Add another role** for the second, and click **Save**.